# Code review: a cleanup script for organization webhook endpoints

A teammate submitted this shell step, meant to remove an organization webhook endpoint through the Claude API and log the `id` field of the reply:

```bash
curl https://api.anthropic.com/v1/organizations/webhooks/$WEBHOOK_ENDPOINT_ID \
    -X DELETE \
    -H 'anthropic-version: 2026-10-21' \
    -H "Authorization: Bearer $ANTHROPIC_API_KEY"
```

**Blocking: the required header is missing.** The script keeps `anthropic-version`, which the Delete Organization Webhook Endpoint method treats as optional, and drops `anthropic-beta`, which it requires. As written the call gets a `404`. The corrected command is:

```bash
curl https://api.anthropic.com/v1/organizations/webhooks/$WEBHOOK_ENDPOINT_ID \
    -X DELETE \
    -H 'anthropic-version: 2026-10-21' \
    -H 'anthropic-beta: webhooks-2026-10-07' \
    -H "Authorization: Bearer $ANTHROPIC_API_KEY"
```

**Change requested: log a different field.** The response is a `BetaDeletedOrganizationWebhookEndpoint` object, and its `id` field is deprecated. Switch the log line to `webhook_endpoint_id`. The output stays the same, since `id` always has the same value.

**Suggestion: record the error code.** On failure the script should print `error.details.error_code` from the body, so that a 403 with `sandbox_egress_restricted` is recognizable in the logs. It should not assume that this is the only failure, because general HTTP errors remain possible.

**No change needed:** the URL is right. `$WEBHOOK_ENDPOINT_ID` fills the single path parameter, `webhook_endpoint_id`, a string whose maximum length is 2048.